Headcount says forty agronomists at a farming cooperative took a Claude course, while the developer's report shows thirty-four. Before hunting for a bug, she checks which records the platform lists.

The Admin API returns Claude Academy enrollments only for current members, and only those that count toward your organization. Whichever of two events came first decides where an enrollment counts:

- Enrolling on Claude Academy: it counts toward the organization or personal account that the member was signed in to at that moment.
- Bringing the course over from Skilljar, the former course site: it counts toward the organization or personal account that the member was signed in to when they first brought courses over. If any of those courses counts toward your organization, later arrivals from Skilljar can too.

Former members and people who were signed in to personal accounts could explain the gap.